The personal access token for the Claude Tag Asana connector should come from a dedicated Asana seat for Claude. This holds on every Asana plan. Give that seat access to only the projects and teams that Claude needs, then generate the token from it and enter it in the connector's form. Asana publishes its own guide to creating the token at developers.asana.com/docs/personal-access-token.